Yusuf, a support engineer at an events company, is adding one small feature to a Zoom helper app: it should fetch the code that identifies a participant for the conference room system. He wants the exact permission for that single call.

The endpoint is "Get participant identifier code", the only entry in the Participant group of Zoom's Conference Room Connector (CRC). The Zoom plugin in Anthropic's knowledge-work-plugins repository lists two granular OAuth scopes, or permission strings, for it in its granular scopes reference:

```
crc:read:participant_identifier_code:admin
crc:read:participant_identifier_code:master
```

Both use the `crc` prefix, the `read` action that matches a Get endpoint, and the resource `participant_identifier_code`. They differ only in the final level, `:admin` or `:master`, a pairing that every CRC endpoint in the reference has.